**Checking and correcting what Claude remembers (legacy memory)**

To see exactly what Claude has stored about them, a legacy memory user (the experience remains in a few Team and Enterprise organizations) goes to Settings > Your Claude and picks "Manage" beside Your memory. With the older Settings layout, the route is Settings > Capabilities, then "View and manage memory." Corrections are made by asking Claude to edit the summary, and custom instructions are added through the pencil icon at the summary's lower left. The window where all this happens is the Manage memory modal.